**Steering the summary and receiving the compaction block**

When Claude's beta Messages API compacts older context automatically, a developer can influence the process in two optional ways. Extra guidance for the summarization is passed as a string, and a boolean decides whether the API pauses once compaction is done and hands the compaction block back to the user. Both settings belong to the `compact_20260112` entry in `context_management.edits`: the string field is `instructions`, and the boolean field is `pause_after_compaction`.

```json
{
  "type": "compact_20260112",
  "pause_after_compaction": true,
  "instructions": "Preserve file names mentioned so far."
}
```